**Q: A coworker told me I can query an older state of a Delta table in Databricks by version number, not only by date. Is that true?**

Yes. Among the Delta Lake features in its Databricks SQL reference, the `sql-queries` skill of Anthropic's data plugin shows time travel, meaning a query against a table as it was earlier, in both forms. `TIMESTAMP AS OF` selects the table as of a date, and `VERSION AS OF` selects it by version number. The skill also lists `DESCRIBE HISTORY`, which shows the table's history.

```sql
-- Time travel
SELECT * FROM my_table TIMESTAMP AS OF '2024-01-15'
SELECT * FROM my_table VERSION AS OF 42

-- Describe history
DESCRIBE HISTORY my_table
```